The operations coordinator at a property brokerage keeps a shared guide to the tools that the agents use. An agent has asked for a lease-summarizing add-on for Claude, and the coordinator needs to record what comes with it and what address it connects to.

The add-on is CREparser Lease Abstraction, a plugin in the Claude marketplace, and its listing names two components under "What’s included." The first is Creparser Leases, which connects to `mcp.creparser.com`. The second is `lease-abstraction`, which the listing describes as using CREparser to abstract (summarize) and review commercial real estate lease PDFs and amendments. The coordinator's entry can therefore be short: one plugin, two parts, with `mcp.creparser.com` as the address that Creparser Leases connects to and `lease-abstraction` as the part described as handling lease abstraction and review.